A freelance developer, Kwame, needs to send a client a project plan for a Zoom integration, with the work broken into stages in a sensible order.

If he builds on Zoom Rivet, a library whose module clients bundle auth, webhooks and REST calls, the rivet-sdk skill in the partner-built Zoom plugin (anthropics/knowledge-work-plugins) gives him an eight-step lifecycle:

1. Select modules.
2. Pick the auth model by module.
3. Configure client options.
4. Register listeners.
5. Start servers.
6. Wire Marketplace subscriptions.
7. Process API calls and events.
8. Operate and upgrade.

Some steps depend on earlier ones. The auth model follows from the module chosen, and the Zoom Marketplace endpoint URL must target each module's receiver port, which for multi-module apps is assigned when the servers start. Kwame can use the eight steps as the stages of his plan.